**Q: Ways to update the litigation-legal practice profile?**

There are three in the `litigation-legal` plugin from Anthropic's claude-for-legal repository. The practice profile is the `CLAUDE.md` file holding your risk calibration, landscape and house style, stored at `~/.claude/plugins/config/claude-for-legal/litigation-legal/CLAUDE.md`.

1. Re-run setup. The cold-start interview is what writes the house profile:

```
/litigation-legal:cold-start-interview
```

2. Open the `CLAUDE.md` file and edit it directly.
3. Tell a skill to record a new position.

Any of the three routes changes the same profile, which persists across every matter in the portfolio.